**Did the team finish inside its latency budget?**

A latency budget is a number of seconds shown to agents next to the elapsed time on their clock line. After a budgeted run of the Claude Cookbook's Python notebook "Multi-agent teams under latency pressure and budgets" (September 18, 2026), a chronological printout marks the lead's answer with the seconds it came inside or past that budget. The same printout lists the moments helpers were spawned and the moment each one reported. Without a budget, those events still print but no comparison appears. The printout comes from `show_timeline`:

```python
result = await run_team(QUESTION, latency_budget_seconds=60)
show_timeline(result)
```